The mobile app of a dance-studio rental service shows each sublease as collapsible cards: who signed, what it costs, who fixes what. Its developer cuts Claude's summary into cards by hunting for words like "rent", and the cuts land in the wrong places.

Have Claude Opus 5.6 mark the boundaries itself. In the Claude API prompt, ask for bullet points nested inside one XML tag per topic, and show the shape:

```text
<parties involved>
- Sublessor: [Name]
// Add more details as needed
</parties involved>
```

Once every part sits between an opening and a closing tag, a post-processing step can lift each one out separately and hand it to its card. All summaries also share one pattern, so a single parser covers every agreement. The tag structure is adaptable: choose headers that match the cards in the app.